**Top-K rounds and two full-set runs**

The top K cases are the highest-signal inputs kept after trimming an eval for a Claude-powered app, and they are what runs in every iteration round. The full set still runs twice: once on the baseline, and once on the winner at the end to confirm the result. Because the K cases and the full set are different populations, a single comparison must never mix scores from both.